**Where the data from a Claude apps gateway goes on AWS**

Claude apps gateway is a private HTTPS endpoint that developers sign in to through an identity provider; it forwards their Claude Code requests to an upstream such as Amazon Bedrock. The example AWS deployment, which is a working example for customer-managed infrastructure and not a supported production deployment, produces three kinds of operational data.

*Client telemetry.* Claude Code emits OpenTelemetry (OTLP) metrics, logs, and opt-in traces, and the gateway relays them. You point `telemetry.forward_to` at an OpenTelemetry collector, such as the AWS Distro for OpenTelemetry (ADOT) collector, and set `listen.public_url` with it. The collector runs as its own internal service reachable over `https://`, and it exports to Amazon CloudWatch, Amazon Managed Service for Prometheus, or any OTLP backend. A destination receives only metrics by default.

*Gateway logs.* Audit events and operational logs come from the gateway process itself, which writes both to stderr. On ECS Fargate, the `awslogs` driver carries them to the CloudWatch log group `/ecs/claude-gateway`. Amazon EKS needs an extra component, because pod logs don't reach CloudWatch by default. Until you install either the Amazon CloudWatch Observability add-on with container log capture enabled or a Fluent Bit DaemonSet, the audit trail is lost.

*Billing data.* Every Bedrock request is signed by default with the gateway's own principal, which is the ECS task role or the EKS IRSA role. AWS therefore records the whole organization's gateway spend under one IAM principal. Two methods split it within AWS's own billing data: `assume_role` separates spend per developer, and Bedrock application inference profiles separate it per team. The two methods can be used together.